**Since adding the autonomy text to our Claude Fable 5.1 system prompt, vague tickets get no clarifying questions. Coincidence?**

It may well be the prompt, because this is a known trade-off. The block that starts "You are operating autonomously." tells Claude Fable 5.1 that the user can't answer questions mid-task, which discourages needless permission requests and early stops. The same block can also make the model less likely to ask when a request is ambiguous. Check that trade-off on your own tasks. One way is to gather some underspecified tickets from your queue, run them with and without the block, and compare whether the model asked, what it assumed, and whether the result was usable for you.